**Removing a single item rather than a whole chat or project**

Sometimes the target is one uploaded PDF or one text document in claude.ai. For an upload, it makes no difference whether it sits in a chat or a project, because the Claude Compliance API (Claude Enterprise only) handles both with Delete file. A project's plain-text document goes to Delete project document, one ID per call. Both are irreversible and need `delete:compliance_user_data`. They reuse the method and headers of this Delete chat request with a different URL:

```bash
curl --fail-with-body -sS -X DELETE \
  "https://api.anthropic.com/v1/compliance/apps/chats/claude_chat_01H5CWunD7RpVJ5bHa8RCkja" \
  -H "x-api-key: $ANTHROPIC_COMPLIANCE_ACCESS_KEY" \
  -H "anthropic-version: 2026-10-21"
```